**Names reserved by SEP-2663**

SEP-2663, the Model Context Protocol's Tasks Extension proposal (created 2026-04-27), reserves four identifiers for the extension, which lets servers answer `tools/call` with an asynchronous task handle:

- the method prefix `tasks/`
- the notification prefix `notifications/tasks/`
- the value `"task"` for the result discriminator `resultType`
- the label `io.modelcontextprotocol/tasks`

The SEP has Final status and is preserved as a historical record of the accepted design, so the current MCP specification is the authority on requirements.